Five steps lead from a policy request to a draft: scoping, a jurisdictional scan, the core policy, state supplements and a cross-check. Before any of them, Claude is instructed to find out which states and countries the company employs people in, and where its handbook is and in what format. That information comes from `~/.claude/plugins/config/claude-for-legal/employment-legal/CLAUDE.md`. The instructions belong to the `policy-drafting` skill, which Anthropic publishes in the employment-legal plugin of its anthropics/claude-for-legal repository on GitHub.